# How to gate Resumable Messages behind an eligibility check in Python

A gateway that serves several Claude models and clouds should turn on Resumable Messages, a beta feature that lets a turn pause and resume, only where it is offered. The platform labels below are the gateway's own strings.

```python
MODELS = {
    "claude-fable-5", "claude-fable-5-1", "claude-fable-5-2",
    "claude-mythos-5", "claude-mythos-5-1", "claude-mythos-5-2",
    "claude-opus-4-8", "claude-opus-5", "claude-opus-5-5", "claude-opus-5-6",
    "claude-sonnet-5", "claude-sonnet-5-5", "claude-sonnet-5-6",
    "claude-haiku-5-5",
}
UNRESTRICTED = {
    "Claude API", "Claude Platform on AWS", "Microsoft Foundry",
    "Google Cloud (Anthropic managed)", "Google Cloud (Google managed)",
}

def eligible(model, platform, govcloud=False, operation=None):
    if model not in MODELS:
        return False
    if platform == "Amazon Bedrock":
        return not govcloud
    if platform == "bedrock-runtime":
        return not govcloud and operation == "InvokeModel"
    return platform in UNRESTRICTED
```

1. **Match the model exactly.** The set holds all fourteen supported models. claude-haiku-5-5 is the only Haiku model in it, and claude-opus-4-8 is the only one with a version below 5.
2. **Apply the Bedrock exceptions.** Neither Amazon Bedrock nor Amazon Bedrock (bedrock-runtime) offers the feature in AWS GovCloud. On bedrock-runtime it runs through InvokeModel only, so a Converse call fails the check.
3. **Allow the remaining platforms.** The Claude API, Claude Platform on AWS, Microsoft Foundry and both forms of Claude Models on Google Cloud have it in beta.
4. **Record the beta status.** Use of the feature falls under the customer's agreement with Anthropic, for example the Commercial Terms of Service, and under the Beta Services section of the Service Specific Terms.

Passing the gate doesn't make every stop resumable. For each response, the gateway still confirms that `stop_details.resumption.type` is `available` before it reads the `token`.